A QA engineer wants Claude to click through a checkout flow in a browser, operate a desktop point-of-sale program, and then look up on the internet whether a payment provider has announced an outage. Everything should run through Claude in Amazon Bedrock on the `bedrock-mantle` endpoint.

Two of the three jobs have a matching tool. Tool use works on `bedrock-mantle`, and that support includes the Browser use tool and the Computer use tool, plus the Bash tool, the Memory tool and the Text editor tool.

The outage lookup cannot rely on Claude's web search or web fetch tools. Those belong to the server-side tools, a group that also holds code execution and advisor, and none of the four is available on `bedrock-mantle`. The engineer has to plan that step without them.